**Q: Do I have to sign in to Microsoft again for every Claude chat? And I mostly use my phone, so can I do all of this there?**

One sign-in is enough. You connect your Microsoft account to the Microsoft 365 connector once, and Claude can then use it in any conversation where you turn the connector on.

Your phone works after that: once Microsoft 365 is connected, you can also use it in Claude for iOS and Claude for Android. The initial connection has one restriction. To connect a personal Microsoft account on a Free, Pro, Max, or Ultra plan, you need to use Claude on the web, starting from the Connectors directory at https://claude.ai/customize/connectors.